**Briefing: what a firm sets up when adopting Claude for Financial Services**

*Subject:* Anthropic's GitHub repository anthropics/financial-services

**The starting plugin.** The repository recommends beginning with financial-analysis, its core vertical plugin. This plugin holds the modeling skills that the rest share: comps, DCF, LBO, 3-statement, deck QC and Excel audit. It also holds all of the data connectors. Further vertical plugins are added afterward, chosen for the workflows that the firm needs.

**The data providers.** Connectors are MCP (Model Context Protocol) servers that link Claude to data. The README lists connectors from Box, Egnyte, Chronograph, PitchBook, LSEG, Aiera, MT Newswires, Moody's, FactSet, S&P Global, Morningstar and Daloopa. Using one may call for a subscription or API key from that provider.

**The Microsoft 365 route.** Some firms run Claude inside Excel, PowerPoint, Word and Outlook by way of the Microsoft 365 add-in. For them the repository supplies admin tooling in `claude-for-msft-365-install/`. Its purpose is to provision the add-in against the firm's own cloud instead of Anthropic's API, and the options named are Vertex AI, Bedrock and an internal LLM gateway.

**How the pieces relate.** The claude-for-msft-365-install plugin is neither an agent nor a vertical plugin. It serves as the on-ramp that deploys the add-in in a tenant. The repository's agents and skills are what runs inside the add-in after that deployment.

**Responsibility.** The repository says that its agents do not make investment recommendations, execute transactions, bind risk, post to a ledger or approve onboarding, and that users are responsible for verifying outputs.